The `explanation`, `model`, `perf` and `attachment` fields add detail to a `RepResult`, which records one repetition (rep) of an example in the hillclimb state schema (v2) of the claude-api skill's eval reports.

```ts
explanation?: { [metric_id]: string },
model?:       string,
perf?:        { [perf_field_id]: number },
attachment?:  string,
```

`explanation` holds the judge's rationale for each metric id. `model` is the id of the model that produced the rep, taken from the response. `perf` maps perf field ids to numbers, and `attachment` is a relative path to an output screenshot for that rep.